**Cleaning up after finished projects**

Two contracts have ended, and Farid's list of places to run Claude still shows both. One ran on his laptop, the other in the cloud. A third entry needs a change.

All of this is handled from the environment selector in the Code tab of Claude Desktop, which lists saved environments, the entries that record where Claude Code runs. If the prompt box is in the middle of the window, the list is in the folder menu (the first control under the box), in its **Environments** submenu.

- **Start a session:** select the entry.
- **Edit:** hover over the entry and click the gear icon.
- **Delete a local or SSH environment:** click **Delete environment** in **Edit environment**.
- **Retire a cloud environment:** cloud environments are archived.

Farid deletes the laptop entry, archives the cloud one, and edits the third through its gear icon.